**A colleague told me the IDC Quanta connector is basically one search tool wrapped up for Claude. Is it really that small?**

It is larger than that. The IDC Quanta connector, which connects Claude to IDC's research library, exposes 24 tools according to its listing in the Claude marketplace. Their names fall under four prefixes:

- `document-download`: 1 tool
- `qda`: 7 tools
- `search`: 4 tools
- `techleader`: 12 tools

Search tools such as `search_search_documents` are therefore a small share of the set. Half of the 24 carry the `techleader` prefix, for example `techleader_list_vendors` and `techleader_get_market`, while the `qda` group includes `qda_qda_list_datasets` and `qda_qda_execute_query`.